**The `id` value in Claude Tag `import` blocks**

`id` in a Terraform `import` block for Claude Tag holds Claude Tag's identifier, not Slack's. A channel import uses the `slch_` ID and sets `to` to an `anthropic_beta_claude_tag_slack_channel` address:

```hcl
import {
  to = anthropic_beta_claude_tag_slack_channel.incidents
  id = "slch_011CZkZmRt4vNq8sHbYw2KdX"
}
```

A workspace import pairs an `anthropic_beta_claude_tag_slack_workspace` address with the `slws_` ID, which List Slack Workspaces returns. Claude Tag covers Claude's settings in Slack, and its API is a beta limited to Claude Enterprise organizations.